**My parser crashed on a `claude_project_document_access_failed` event with no document ID. Isn't that field always there?**

It isn't. On this Claude Compliance API activity, `claude_project_document_id` is typed `optional string or null`, and it is absent when the request didn't carry a well-formed document identifier. When it does appear, it's the tagged ID of the document the request tried to access, such as "claude_proj_doc_01HX...".

The event itself, returned by `GET /v1/compliance/activities`, records a failed attempt to access a document in a Claude project. The field to lean on is `claude_project_id`, a non-optional string with the tagged ID of the project the request targeted, such as "claude_proj_01HX...". Key your handling on the project, and treat the document ID as extra detail.